"Claude Code, Level 2: From One Change to Whole Projects" is a virtual workshop run by Anthropic. It lasts 90 minutes, is offered on multiple dates, and carries the tagline "Delegate the project, not the task." Attending the workshop costs nothing. Following along, however, requires a paid Claude plan, and any paid plan will do.